To compare against a general ledger (GL) posting, the matching subledger transaction has to be retrieved with its trade id, trade and settle dates, counterparty, source feed and the foreign exchange (FX) rate applied. Claude is told to get that record via the subledger MCP (Model Context Protocol) connector. This is the "Pull the subledger side" step of the break-trace skill, which belongs to the GL Reconciler agent plugin in Anthropic's `anthropics/financial-services` repository.